**What Configure signals**

**Configure** appears on the **Programs** page of the Claude Console (platform.claude.com/settings/programs) once a Claude Platform company has access following its acceptance of the Enterprise Frontier Safeguards (EFS) terms. For a company using EFS, which is in beta, the next task is adding cloud resources. A company that uses only Enterprise Data Controls, covered by the same terms, doesn't need its own storage bucket. If **Configure** isn't shown, the EFS setup guide lists cases to check under accepting the terms.